An operations coordinator asks Claude to collect supplier emails, look something up on a vendor's website, and enter the results in a desktop scheduling program. She assumes she must spell out a method for each step.

Claude Cowork chooses the method itself, using the most precise tool first. Connectors come first: if one is available, such as Gmail, Google Drive, Microsoft 365, or Slack, Claude uses it, so a connected Gmail account covers the emails. When no connector exists, Claude may use a browser, either the one built into the Claude Desktop app or her own Chrome through Claude in Chrome if that is her preferred browser. Screen interaction comes last. Through computer use, Claude clicks, types, and navigates desktop apps like the scheduling program. Computer use must be enabled first and is in beta for Pro, Max, and Ultra plans on macOS and Windows.